**Token ledger: one conversation on Claude Haiku 4.5 and Claude Opus 4.5**

This ledger follows two turns of a trip-planning chat through the Claude API, with thinking enabled and no tools. The counts are illustrative and assumed equal on both models. The application passes every block back.

Turn 1 sends a 500-token system prompt and a 200-token user message. Claude produces 3,000 thinking tokens and a 400-token reply. Turn 2 adds a 150-token user message.

| | Claude Haiku 4.5 | Claude Opus 4.5 |
|---|---|---|
| Turn 1 input | 700 | 700 |
| Turn 1 output | 3,400 | 3,400 |
| Turn 2 input | 1,250 | 4,250 |

Both columns grow because tokens accumulate: a turn's input is the previous conversation history plus the new user message, and each reply joins the next input until the context window limit cuts off the output.

In turn 1, the 3,000 thinking tokens count toward the context window, fall within `max_tokens`, count toward rate limits and are billed as output tokens. That output charge happens once.

The columns part in turn 2. Claude Haiku 4.5 is a model on which the API strips previous thinking blocks automatically, as it does for earlier Haiku models, Opus models before Claude Opus 4.5 and Sonnet models before Claude Sonnet 4.6. The application doesn't have to remove them, and the freed capacity remains available for conversation content. Claude Opus 4.5 keeps the blocks by default, so the 3,000 tokens reappear and are billed as input tokens.

A fixed figure such as 3,000 shouldn't be assumed for requests that use adaptive thinking. There Claude determines its thinking allocation dynamically, and usage varies from request to request.